**Q: We've got our own benchmark scripts and I really just want a menu of options for speeding up our Claude API calls. Is that too small a job for `/claude-api latency-optimize`?**

A list of options is one of the intended uses. This claude-api skill workflow can answer a single question, try one idea, list options, link you to the right page, or run an unattended search for improvements while you're away. None of these is a lesser way to use it.

Your scripts matter too, since the work is fitted to how your project already tests and measures things. Where your request leaves something open, the workflow does the sensible thing, tells you what it assumed, and carries on.